**An app that only knows the process failed**

Fatima builds an internal tool on the Agent SDK that resumes Claude Code sessions tied to git worktrees, which are separate checkouts that isolate each session's edits. When a resume is refused, her dashboard shows a generic failure, because all she has been checking is the non-zero exit.

The reason is available in the output stream. With `--output-format stream-json`, a worktree-resume refusal also arrives on stdout as a `result` message. Its subtype is `error_during_execution`, and its `errors` array carries the same text as the `Error:` message. Fatima can watch for that subtype and display the contents of `errors`, so her users see why the resume stopped.

She has to check the installed version. Before Claude Code v2.1.260, a worktree-resume refusal produced no `result` message, so her handler receives one only on v2.1.260 or later.